The `data_controls` requests set encryption keys or buckets for Claude Models on Google Cloud (Google managed). Both are sensitive actions in a Claude Console organization, meaning they should be sent with an access token, but the scope differs:

```
POST /v1/organizations/providers/google/projects/{project_number}/data_controls
POST /v1/user_profiles/{user_profile_id}/providers/google/data_controls
```

The project request takes the `org:admin` scope. The request for one user profile needs `user:developer` or `workspace:developer` instead.